The chief medical officer of a primary-care-led enterprise is weighing a long commitment to a records platform and asks how the vendor views its tie to its AI supplier. Kyna Fong, CEO and Co-Founder of Elation Health, addressed this in Anthropic's customer story: "We see our relationship with Anthropic as a long-term, strategic partnership centered on bringing clinician-focused AI to primary care." She named three areas where she expected the collaboration to deepen: "evaluation frameworks, domain-specific prompting patterns, and emerging model capabilities that can further reduce primary care burden." Those are Fong's stated expectations for the future. The work already in place includes Clinical Insights, the chart summary feature in Elation's electronic health record, which Claude Haiku 4.5 powers exclusively.